A school's IT coordinator, Martin, wants a weekly note about lab bookings to land in the staff channel on Zoom, posted under a person's account and not a bot's. He needs to know which steps his script should take and in what order.

His case matches the "as user" approach in the team-chat skill of the Zoom plugin, a partner-built Claude plugin in Anthropic's knowledge-work-plugins repository. According to that skill, a scheduled alert sent as a user goes through the Zoom Team Chat API in three steps:

1. A cron job (a scheduled task) triggers.
2. The job refreshes the user token.
3. The job sends a message to a channel.

The token refresh sits between the trigger and the send, so Martin's script refreshes the user token first and only then posts the lab note to the staff channel.